**Q: My Claude newsletter has the right content but the layout is bland. How do people get the ones that look like a real news site?**

They describe the look in the prompt. Descriptive design phrases such as "print-like typography" or "institutional publishing elements" lead Claude to design and format the information in a way that mimics digital publications and online news sites. When a prompt has no such phrases, Claude may default to more basic formatting, which is probably what happened to yours. Ask Claude to update the newsletter with wording along these lines:

```
Use a dense but readable layout. Print-like typography with tight leading. Include institutional publishing elements.
```